**Do I have to write my own handler for `stop_reason: "refusal"`?**

*I was about to code a wrapper that catches declined requests and resends them to another model. Before I do, does the Anthropic SDK already cover this?*

It does. The SDK ships with a refusal-fallback middleware. When a request sent through the beta Messages client (`client.beta.messages` in Python) is declined with `stop_reason: "refusal"`, the middleware automatically sends it again to a fallback model. Two caveats matter. First, it is opt-in: it runs only if you register it. Second, streaming is not fully covered. On a streaming request the middleware can hand the refusal back to your code without resending, even when a fallback model is still left, so keep a code path that handles a refusal.